**Q: One group shouldn't have Claude reading their mail via the Microsoft 365 connector. Can I just untick it on their card?**

Unticking isn't enough, because Microsoft Entra grants every permission approved for the application. In Claude for Government, use a separate application:

1. Register a second Entra application and approve only the permissions the group should have.
2. On the group's **Microsoft 365** card, enter its **Client ID**, select only those permissions under **Access**, and save.
3. Look up group members to confirm they get the group's card. Check anyone also in another group, because a higher-priority group's settings would apply to them instead.
4. Have members restart Claude Desktop and select **Connect** again.